An onboarding dashboard at an invoice-reconciliation company pulls all client records from the Claude API in one call, and the column meant to show whose application Anthropic accepted is always empty. The records are user profiles, one per end customer (business client), and these clients apply directly to Anthropic for zero data retention (ZDR) on Covered Models. The list call for user profiles doesn't return the approval status, which explains the blank column. Each profile has to be retrieved individually by its ID. With the Python SDK:

```python
client = anthropic.Anthropic()

profile = client.user_profiles.retrieve(profile_id)

print(profile.programs)
```

The dashboard repeats the retrieval for every stored profile ID and reads the data retention exemption's status from `programs`. The request shouldn't send a beta whose name starts with `user-profiles-`, since some of those omit the status.